Where does the screen size go? A developer building a gym's class-scheduling agent on `claude-opus-4-8` looks for width and height settings, and meanwhile captures the whole window, toolbar included, at whatever size it happens to be.

The browser use tool on the Claude API declares no display dimensions, and one entry is enough to add it:

```json
{ "type": "browser_toolset_20260801" }
```

Claude infers the viewport size, the visible page area, from the screenshots the application returns. Those should be kept at one consistent size throughout.

Coordinates are viewport pixels in the space of a full-viewport `screenshot`. The origin is the top left of the rendered page, and no desktop or window frame surrounds it. The gym agent's executor should capture only the viewport, hold its size fixed, and measure `x` and `y` from the page's corner.